Dmitri inherited a video-interview web app with listeners scattered across a dozen files, and he wants them set up in one place. The event-handling guide for the Zoom Video SDK for Web, part of the Zoom plugin for Claude, shows a `ZoomEventHandler` class for this. It is built with `client` and `stream`, and its `init()` method registers eight groups of handlers: connection, participant, video, audio, share, chat, recording and device. Each handler is bound with `.bind(this)`, so methods such as `handleUserRemoved` can use `this.stream`. One group and the usage look like this:

```javascript
setupChatEvents() {
  this.on('chat-on-message', this.handleChatMessage.bind(this));
  this.on('chat-privilege-change', this.handleChatPrivilegeChange.bind(this));
}
```

```javascript
const eventHandler = new ZoomEventHandler(client, stream);
eventHandler.init();
```

The example's `init()` does not register caption, network quality or statistics events, so Dmitri would add those himself.